**Q: Is there a full example anywhere of the canva-creator skill turning a brief into scheduled posts?**

Yes. The canva-creator skill in Anthropic's small-business plugin, kept in the GitHub repository anthropics/knowledge-work-plugins, includes a worked example titled "Retail Boutique Brief → Campaign". It follows a sample business, Bloom & Thread, a women's clothing boutique in Charleston SC, as a content brief becomes a social campaign scheduled in HubSpot. The example states its account tiers up front: Canva Teams, without Enterprise, and HubSpot Marketing Hub Professional. Along the way it shows the posting calendar, the Canva template exchange, the caption drafts and the scheduled queue, together with the owner's replies at the approval points.